**New to this. Could someone give me a curl command that lists External Storage on the Claude API, so I can try it from my terminal?**

This command calls the beta List External Storage endpoint, `GET /v1/organizations/external_storage`, on `api.anthropic.com`:

```bash
curl https://api.anthropic.com/v1/organizations/external_storage \
    -H 'anthropic-version: 2026-10-21' \
    -H 'anthropic-beta: efs-2026-10-01' \
    -H "Authorization: Bearer $ANTHROPIC_API_KEY"
```

Set the `ANTHROPIC_API_KEY` environment variable to your API key first, because the command sends it as a Bearer token in the `Authorization` header. The other two headers give the API version and the beta name. With no query parameters, you get up to 20 results, newest first. Claude Platform on AWS uses a different host and AWS SigV4 signing instead.